Arca Life Sciences, a free Claude marketplace plugin also titled Arca FDA, Trials & PubMed, supports research in FDA records and FDA databases. Its listing names openFDA, Drugs@FDA, FDA approvals and drug approvals. It also names FDA warning letters, complete response letters (abbreviated CRL), Form 483, FDA inspections, import refusals and enforcement reports. The search is read-only and limited to the records Arca mirrors.